An IT administrator, Hana, builds a report of which Claude Code release each engineer is running. Most rows look consistent, but a few show version numbers that seem to follow another scheme, and she suspects a broken install.

Those rows may well be correct. In Claude Code's OpenTelemetry export, the `service.version` resource attribute normally holds the Claude Code version. Local sessions started from the Code tab in the Claude Desktop app are the exception: by default they report the version of the Desktop app.

Hana can use `service.name` as a first check. It defaults to `claude-code` for terminal sessions and to `claude-code-desktop` for Code tab sessions. That second name covers local, SSH and WSL Code tab sessions, while the Desktop app version default applies to the local ones.